`inference_hooks_circuit_breaker_tripped` is the activity to alert on when you monitor Inference hooks in a Claude Enterprise organization. It appears in the organization's Activity Feed when the circuit breaker trips, meaning that sustained failures of your AI security server have stopped enforcement. A SIEM or other monitoring that ingests the feed can raise an alert from it. The activity is recorded only when the Compliance API is enabled for the organization. Administrators also get a notice of each trip in the claude.ai notification center.